**Claude Opus versions with adaptive thinking on two cloud platforms**

Claude Opus is the largest family supporting adaptive thinking on Claude Models on Google Cloud (Google managed) and Microsoft Foundry (hosted on Anthropic), with six versions available through the Messages API: Claude Opus 5.6, Claude Opus 5.5, Claude Opus 5, Claude Opus 4.8, Claude Opus 4.7, and Claude Opus 4.6. Adaptive thinking lets each of them determine, for every request, whether to reason first. Where a model has it off by default, set `thinking` to `{"type": "adaptive"}`.